**Q: Staging responses from Claude include `input_transformations`; production ones don't have the key at all. Same model. What differs?**

Check the `anthropic-beta` header on the production requests. The Claude Messages API adds `input_transformations`, the report of replayed `thinking` blocks that were dropped or failed the preserved-thinking check, only when the request carries this beta header:

```http
anthropic-beta: thinking-binding-controls-2026-08-01
```

Without it the field is absent and any drop happens silently, so a missing key says nothing about whether reasoning survived. With it, every response from a thinking-capable model, for example Claude Fable 5.2, includes the field at the top level of the body as a sibling of `usage`, even when the value is just `[]`.